Some developers look for a way to switch thinking on when they start using Claude Opus 5.6. It needs no switching on: thinking on this model is adaptive and always on, meaning the model judges for itself how much to think. What a developer can influence is depth. The control for that is the effort parameter, which falls back to `medium` on the Claude API if a request omits it.